`earlierNames`, `image`, `database`, `environments`, and `release` are the top-level keys of `cma-server-values.yaml` for a new Kubernetes install of self-hosted Claude Managed Agents.

```yaml
earlierNames: false
release: 1.2.3
image:
  registry: us-docker.pkg.dev/my-project/cma
database:
  url: host=10.20.0.5 port=5432 user=cma_server dbname=cma_server sslmode=require require_auth=scram-sha-256
environments:
  - name: default
    namespace: cma
```

Set `image.registry` to the `REGISTRY` of your image builds and `release` to their `TAG`. Drop `require_auth` if the database doesn't store passwords as SCRAM. A file with no `release` still installs, but the chart will refuse every later `helm upgrade`, including a settings-only one.